Remove a Telemetry Destination Workspace is a Claude API operation that removes one workspace from a telemetry destination's workspace list. Telemetry destinations are OpenTelemetry destinations registered for an organization. The operation uses the DELETE method, and its path contains both the `destination_id` and the `workspace_id` of the workspace to remove:

```
DELETE /v1/organizations/telemetry_destinations/{destination_id}/workspaces/{workspace_id}
```